A streaming service's engineer has already pinned the company's captioning plugin, so uploads are stored without being served. She now needs a gate that decides whether tonight's build goes out.

With the Plugins API for Claude Enterprise, each run starts by recording the plugin's `latest_version_id`. It then uploads the build with `POST /v1/organizations/plugins/{plugin_id}/versions` and reads the new version's `content_scan`, the result of content scanning, until its `status` is no longer `processing` or her time limit passes.

The result drives the gate:

- `null`: no scan exists to check, so the build can be promoted.
- `completed` with `pass` or `warn`: the build can be promoted.
- Anything else: no promotion in this run, and the pipeline keeps the version's ID.

Promoting means sending the new ID as `served_version_id` to `POST /v1/organizations/plugins/{plugin_id}`. A run that promotes nothing still sends that request, naming the version she wants served.